Language and hosting platform both decide whether the SDK can retry a Claude refusal. On the language side, Ruby, PHP, Java, Go, C#, TypeScript and Python qualify. On the platform side, beta support covers Microsoft Foundry, Claude Models on Google Cloud (Google managed or Anthropic managed), Claude Platform on AWS, Amazon Bedrock including bedrock-runtime, and the Claude API. The middleware offered across these SDKs and platforms is client-side fallback.